A system prompt that re-renders the current time on each call, though nothing uses it, changes the conversation record that Claude models with preserved thinking compare against each replayed `thinking` block. A plugin that lands inline on the second request does similar damage. Nobody designed either change, so the treatment is outright removal, with no replacement built for it. In an audit of a Claude API harness, such changes are classed as accidental edits.